`references/math.md` is a file inside the `k12-check-for-understanding` skill, one of four agent skills in Anthropic's GitHub repository anthropics/k12-teacher-skills. It holds the full instruction set for the build, which is Step 4 of the skill's SKILL.md. In that step Claude writes a formative check of 1–3 items for a math standard. The file covers the aspect of rigor, the mapping of documented errors to stem features, item design and the teacher-facing notes.